**`/goal` works on my personal laptop but not on my work machine. Which Claude Code settings can disable it?**

Two hook-related settings make `/goal` unavailable, since the evaluator that checks your completion condition is part of the hooks system:

- `disableAllHooks`: the command is off when this is `true` after settings precedence applies. The final resolved value is what counts, so look beyond any single settings file.
- `allowManagedHooksOnly`: the command is off when this is set in managed settings.

Compare both across your two machines. If neither explains it, look at workspace trust, because `/goal` follows the same trust rule as hooks in settings files.